**What happens when a workflow wants 100 agents in parallel?**

In Claude Managed Agents (beta), a workflow is an agent-written program that runs many agents, each working in a session thread. If it has 100 agents' worth of parallel work, the threads don't all work together: after 64 are working, the run waits for one to finish before creating another. The figure of 64 isn't guaranteed by the API, so a client shouldn't depend on it. This is the limit on threads working at once in one workflow run.